Suppose you have already registered a client ID with a remote MCP server and want Claude to identify itself with it on a custom connector. Enter that client ID while adding the connector, and fill in the secret only if the authorization server demands it; otherwise leave it empty. The **OAuth client** option that accepts these values reads **Use your own OAuth client** or **Your own OAuth client**, depending on the form of the dialog.